**Q: The clinical trials MCP server is just an optional extra for the clinical-trial-protocol-skill, isn't it?**

No, it's marked as required. The clinical-trial-protocol-skill in Anthropic's anthropics/healthcare repository lists the clinical trials MCP server, which supplies its tools for searching trials and retrieving trial details, as a required prerequisite. There are two ways to set it up: drag and drop the server's `.mcpb` file into Claude Desktop, or configure it manually in Claude Desktop settings. For verification, Step 1 of the skill, the step that researches similar protocols, automatically tests MCP connectivity at startup.